**A nightly job that checks links and then pulls usage**

Consider a scheduled job that first confirms which customers are still linked and then collects what each one used. Under Linked billing, part of the Claude Platform OAuth Beta Service (endpoints, parameters, and behavior can change), this job holds two credentials. Confirming a link, or ending one through the Claude API's unlink endpoint, is done as the app's operator service account, with a federation rule granting `workspace:developer`. Collecting the usage goes through the Usage and Cost Analytics API, and that step takes an Admin API credential.